**I tried adding a member to an RBAC Group via the Claude organization API and got a 400 with `rbac_group_grants_owner_access`. What does it mean?**

A role attached to an RBAC Group in your request grants owner access. For such a group, the Claude organization API does not add members, whether directly or through an invite. It also does not remove the group's members or delete the group. The error comes with HTTP status 400, and its details object is `RBACGroupGrantsOwnerAccessErrorDetails`, which carries the same code:

```
error_code: "rbac_group_grants_owner_access"
```

To make the change, use the organization's admin settings in Claude.